# Design note: `HookMatcher` settings in the Python Agent SDK

`HookMatcher` is the dataclass in `claude-agent-sdk` that matches hook callbacks to specific events or tools. It has four fields, all optional.

```python
@dataclass
class HookMatcher:
    matcher: str | None = None
    hooks: list[HookCallback] = field(default_factory=list)
    timeout: float | None = None
    on_failure: Literal["continue", "block"] | None = None
```

**Selection.** `matcher` takes a tool name such as `"Bash"` or a pattern such as `"Write|Edit"`. `hooks` lists the `HookCallback` functions to execute.

**Time limits.** `timeout` is measured in seconds. If it is omitted, the default depends on the event. Most events get 600 seconds, but `UserPromptSubmit`, the event called when a prompt is submitted, gets 30. A callback that needs longer than 30 seconds on that event should have an explicit `timeout`.

**Failure handling.** `on_failure` accepts `"continue"` or `"block"` and defaults to `None`. With `"block"`, a failing callback blocks the action. That suits a callback that checks shell commands, where the command should not go ahead if the check itself breaks:

```python
def shell_guard(check: HookCallback) -> HookMatcher:
    return HookMatcher(
        matcher="Bash",
        hooks=[check],
        timeout=60,
        on_failure="block",
    )
```

**Events outside tool calls.** Besides `UserPromptSubmit`, several events mark other points in a run. `Stop` is called when execution is stopping, `PreCompact` comes before message compaction, and `Notification` handles notification events. `SubagentStart` and `SubagentStop` are called at the start and stop of a subagent.